**Side effects of trimming history at a second compaction**

Q: Experienced user here. I held on to old messages through one compaction for an async call. A second `compaction` block has arrived. Anything to check before cutting everything above it? I changed tools mid-conversation.

A: Confirm two things about the newer block: it contains a summary, and no async tool call was running at it, meaning no call's latest `tool_result` before the block has `status: "running"`. With both true, the Claude API lets you drop all messages before that block.

Your tool changes matter here. Dropping those messages also undoes any `tool_addition` or `tool_removal` block among them, so review which ones you're discarding. This applies to threshold compaction, the beta `compact_20260112` edit.